# Secrets inventory template for the Claude Compliance API

Each row tracks one credential for a team that has provisioned both key types and runs a workflow that reads and deletes data.

| Entry | Type and prefix | Created in | Compliance API scope |
| --- | --- | --- | --- |
| Reader | Compliance Access Key, `sk-ant-api01-` | claude.ai | `read:compliance_user_data` |
| Deleter | Compliance Access Key, `sk-ant-api01-` | claude.ai | `delete:compliance_user_data` |
| Feed | Console Admin API key, `sk-ant-admin01-` | Claude Console | `read:compliance_activities` |

**Reader and Deleter stay separate.** Deletion of user chats, files, projects, and code artifacts is permanent. With the scopes on two keys, a leaked Reader cannot remove anything. A read-only eDiscovery tool gets no Deleter row at all.

**Feed is more than a feed credential.** The Admin API accepts the same key for managing the Claude Console organization.

**Storage.** All three are handled like production database credentials. They live in a secrets manager, never in source control or SIEM forwarder configuration. A Compliance Access Key's full secret is displayed only once, so it is stored immediately upon creation.

**Shell names.**

```bash
export ANTHROPIC_COMPLIANCE_ACCESS_KEY=sk-ant-api01-...
export ANTHROPIC_ADMIN_KEY=sk-ant-admin01-...
```

Distinct names stop the Admin API key from overwriting the Compliance Access Key. The cURL examples use the first variable; an Activity Feed call made with the Admin API key uses `$ANTHROPIC_ADMIN_KEY` instead.

**Changing a row.** Compliance Access Key scopes cannot be edited. Create the replacement with the wanted scopes, and only then delete the old key.